Three AWS credential values go into the curl call that lists a workspace's rate limits on Claude Platform on AWS. The access key ID and the secret access key are given to curl's `--user` option for SigV4 signing. The third value, the session token in `$AWS_SESSION_TOKEN`, is not part of `--user` and travels as a request header. For List Workspace Rate Limits, that header is written `-H "x-amz-security-token: $AWS_SESSION_TOKEN"`.